Direct use of Claude Platform rather than a cloud provider, Enterprise Frontier Safeguards (EFS) used for one's own organization rather than offered to customers, and no user profile attached to the workspace: all three must hold together. EFS is the offering that lets an organization bring its own storage and do its own review. The three points are the test that Anthropic's Claude Managed Agents service applies before it runs a session in a workspace where Anthropic Human Review, Anthropic's review of automated safety findings, has been turned off.